Aisha maintains a small HTTP wrapper that her company uses for administrative calls to the Claude API. She is adding a function that stops trace data from going to a retired backend, and she needs to decide which request headers her function signature should expose and whether any must be mandatory.

The endpoint she is wrapping is Delete a Telemetry Destination, `DELETE /v1/organizations/telemetry_destinations/{destination_id}`, listed among the beta organization endpoints. It accepts two headers, and both are optional. `anthropic-version` is a string, for example `2026-10-21`. `anthropic-beta` is an array of `AnthropicBeta` values. Her wrapper can therefore model them as an optional string and an optional list. Authentication is separate: a request to `api.anthropic.com` also sends `Authorization: Bearer` with an API key. The deletion itself can't be reversed.